Guild recruiters in an online game collect applications as loose chat messages, and a C# companion app should turn them into records. Its developer scans `MessageCreateParams` for the spot where a hand-built description of the record belongs.

With the typed helper there is nothing to hand-build. For structured outputs, which make Claude answer in JSON that follows a schema, the Claude C# SDK takes the schema from the type argument of the generic `client.Messages.Create<T>()` overload. The parameters need only `Model`, `MaxTokens` and `Messages`:

```csharp
using Anthropic;
using Anthropic.Models.Messages;
using Anthropic.Services;

var client = new AnthropicClient();

var response = await client.Messages.Create<Applicant>(new MessageCreateParams
{
    Model = Model.ClaudeOpus5_6,
    MaxTokens = 1024,
    Messages = [new UserMessageParam { Content = "Mira here, happy to do a trial raid." }],
});

public record Applicant
{
    public string Name { get; set; } = "";
    public bool TrialRequested { get; set; }
}
```

`T` can be a plain class or a record. The SDK derives a JSON schema from it, transforms that schema, and parses each text block back into the type.